**How do I reference our own skill on an agent? Must I pin a version?**

In Claude Managed Agents (beta), a custom skill is one that was created in your organization via the Skills API. You reference it by its `skill_id`, the ID that comes from the Skills API, with `type` set to `"custom"`. The `version` field is optional. It accepts `"latest"` or a specific version number and defaults to `"latest"`, so pinning is your choice.

A Python SDK example:

```python
agent = client.beta.agents.create(
    name="Financial Agent",
    model="claude-opus-5-6",
    system="You are a financial analysis agent.",
    skills=[
        {"type": "custom", "skill_id": "skill_abc123", "version": "latest"},
    ],
)
```

Replace `skill_abc123` with your skill's real ID. Pre-built Anthropic skills differ in that they are referenced by a name such as `xlsx`.